For an earlier model with no adaptive thinking, such as Claude Opus 4.5, Claude Platform still provides a way to assign a fixed number of thinking tokens. Billing, streaming, display, and thinking blocks work by the same rules as in adaptive thinking. The setting is extended thinking, its budget field is `budget_tokens`, and its fields appear in the API reference under `thinking_config_enabled` on `messages`. It is deprecated, with adaptive thinking plus effort as the migration target.